A bike shop owner sets a phone alarm for eight each morning so he remembers to check a supplier's website for restocked parts. He wants Claude to do the check on its own.

Scheduled tasks in Claude are the way to run a task on a schedule. His task involves a website opened in Chrome through Claude in Chrome, the browser extension, so two conditions apply. He has to set the task up in Claude Desktop, and he has to turn on the option called "Require this computer."

A task configured this way runs while the computer is awake and Claude Desktop is open. For the eight o'clock check, the shop computer needs to be awake at that hour with the desktop app still running, so he stops putting it to sleep overnight.